**Intended destination of a Beta MCP extension**

The intended destination says whether a Beta Model Context Protocol (MCP) extension is meant to become Stable or to be promoted to Core, the core specification. SEP-3392 (created 2026-09-25) says that the SEP taking the extension into Beta SHOULD state it. It is a signal to implementers, not a commitment. Extension Maintainers MAY change it during Beta, and such a change SHOULD be announced like a breaking change. The SEP that moves the extension out of Beta makes the actual decision.